**Q: New to engineering here. What does Claude for Manufacturing's trade-study-report skill mean by a "trade study"?**

The skill defines a trade study as the formal way an engineering team chooses between design options. Its definition has five parts. The team names the criteria that matter and assigns weights saying how much each one matters. Every option is then scored against each criterion, and a weighted total ranks the options. Finally, a memo defends the pick in review. The trade-study-report skill takes a matrix in which the criteria, weights, options and scores are already filled in, then computes the ranking and writes the memo.